Claude's approval page, where a person approves your request to learn who they are, is the first thing to expect after signing in during a test server check of sign-up from a connector (beta). Approving leads to your sign-up steps, if you have any, and then to your permission screen. Confirm that your privacy policy and terms were shown before the account was created. Allowing access should bring you back to Claude with the connector connected. Finish by removing the custom connector that you added for the test.